**Q: What's the harm in letting servers optionally advertise tools in their Server Cards now? What would have to happen first?**

SEP-2127, the Final Model Context Protocol proposal for MCP Server Cards (created 2026-01-21), names two risks in adding primitives (tools, resources and prompts) too early. It could disadvantage dynamic servers, whose primitives change with user, session or configuration and so cannot be captured reliably in a static card. It could also encourage clients to rely on information that may be incorrect.

The SEP leaves room for primitives later. It says a follow-on SEP should address the prerequisites, such as variant enumeration and clear consumer contracts, before primitive advertisement is added. As accepted, Server Cards leave primitives to runtime listing over a live connection.